A language-tutoring startup sends quick vocabulary drills to `claude-haiku-5-5` and essay feedback to `claude-opus-5-5`. Its developer is writing a cost report that estimates charges for declined requests, and he wants to know whether the same billing logic holds for both models.

It does, because both are covered by Claude Platform's refusals and fallback pricing. Those rules state which refusals (declined requests) are billed and what a retry on another model adds. They cover these models:

- `claude-fable-5-2`, `claude-fable-5-1`, `claude-fable-5`
- `claude-mythos-5-2`, `claude-mythos-5-1`, `claude-mythos-5`
- `claude-opus-5-6`, `claude-opus-5-5`, `claude-opus-5`
- `claude-sonnet-5-6`, `claude-sonnet-5-5`
- `claude-haiku-5-5`

The amounts still depend on the model. A billed refusal is charged at the prices of the model that ran it, so his report should look up prices per model while sharing the logic that decides whether a charge applies.